`memory_stores.create` followed by `memory_stores.memories.create` is the Python SDK pattern for preparing memory in Claude Managed Agents (beta). The first call makes a memory store, a collection of text documents kept across sessions. The second, which is optional, seeds it with a memory (one document at a path) before any agent runs.

```python
store = client.beta.memory_stores.create(
    name="User Preferences",
    description="Per-user preferences and project context.",
)

client.beta.memory_stores.memories.create(
    store.id,
    path="/formatting_standards.md",
    content="All reports use GAAP formatting. Dates are ISO-8601...",
)
```

A memory seeded this way is capped at 100 kB, which is about 25k tokens.